`client_assertion()` is the Python helper in the Sign in with Claude examples (Claude Platform, beta) that returns the app's client assertion, a short-lived JWT from the developer's identity provider. It opens the file whose path is in the `CLIENT_ASSERTION_FILE` environment variable and does so on every call, because the file rotates:

```python
import os
from pathlib import Path

def client_assertion() -> str:
    return Path(os.environ["CLIENT_ASSERTION_FILE"]).read_text().strip()
```

A public client has no assertion and omits this function.